"I can't find sales.csv," the agent replies, about one night in five. A bakery chain's nightly script asks the agent to forecast tomorrow's flour order and copies the spreadsheet over at the same time, in a parallel step.

The chain uses self-hosted Claude Managed Agents with a worker that its own developer starts. In that setup the developer moves files directly, because no API serves the working directory, the folder where the agent keeps its files. The order of the steps matters:

1. Put `sales.csv` in the working directory.
2. Send the message only after the file is in place.
3. Afterward, read the agent's results from that same directory.

Making the copy finish before the message goes out removes the race. The forecast that the agent writes is then picked up from the directory where the spreadsheet was placed.